An interactive-fiction app on Claude Mythos 5.2 discards the oldest scenes when a story gets long. Its monitoring removes duplicate lost-reasoning reports by their position in the request, and the total jumps after every cut.

Position is the flaw. When preserved thinking rejects a stale `thinking` block in `drop_block` mode, the Claude API's `input_transformations` entry gives a `path` to that block in the current request. Truncating or compacting the history shifts indices, so one block shows up under a new `path` and gets counted a second time.

The stable identity is the block's own content: resolve the `path` in the body that was sent, then use the `signature` (or `data` for a `redacted_thinking` block). The `drop_block_probe.py` replay script keys on the block in this way and keeps the `path` only as part of its record.